A backend engineer's draft notebook opens with three paragraphs about the components he wired together, and a reviewer says it loses the reader. The checklist in the cookbook-audit skill, part of the anthropics/claude-cookbooks repository, describes the opening it expects instead.

An introduction should hook with the problem being solved in 1-2 sentences, then explain why it matters in another 1-2 sentences. Next it lists 2-4 learning objectives as bullet points, which the skill calls TLOs and ELOs, short for Terminal Learning Objectives and Enabling Learning Objectives. Throughout, it "Focuses on value delivered, not machinery built". One sentence mentioning broader applications is optional. This matches the skill's principle of problem-first framing, and Section 1 of `style_guide.md` is where the checklist points for introductions.